Different business numbers live in different systems. Card spend and expense detail come from Ramp and Expensify, both of which are only read here, with Expensify limited to read-only search. Orders, revenue by SKU and fulfillment status come from Shopify. Settlements, fees, refunds and transaction detail come from Stripe, Square and PayPal, while pipeline value, deals, stages, owners and close dates come from HubSpot. Alongside a connected ledger, these are the tools queried by report-builder, a skill in Anthropic's Small Business plugin.